Switching an MCP tool off personally, or through a repository's rule, does not normally count as a block in Claude Code's HIPAA handling. A block comes from the organization or the member's role, a host's `always_deny` mark, or a managed-settings deny rule naming the tool. In two kinds of start the person's switch does count, because denies passed as `--settings` or `--disallowedTools` are treated as managed: when Claude Desktop launches Claude Code via an SSH host's own launcher, and when `--managed-settings` is unreadable. The `hipaa-default` mod sees each such block as a `ceiling` of `deny`.